**HTTP hooks and their `headers` setting in Claude Code 2.1.326**

HTTP hooks in Claude Code, Anthropic's agentic coding tool for the terminal, have a `headers` setting for the request they send. Version 2.1.326 changed them to ignore two headers given there, `Content-Length` and `Transfer-Encoding`. The length of the request comes from its body and not from a value written in that setting.